Repackaging is not part of replacing an earlier Claude Desktop install on a Mac. In third-party (3P) deployments, an administrator who wants standard users to get automatic updates with no administrator prompt hands the installer to the organization's mobile device management (MDM) tool as it is. The file that the MDM deploys is the unmodified `.pkg` of Claude Desktop 7.37095.0 or later.